A 5-point scale gives developers a way to check whether editing a prompt actually made the responses better. The grading can be done by subject matter experts, who score response quality on that scale. According to Anthropic's announcement of July 9, 2024, this expert grading is one of the prompt evaluation capabilities of the Anthropic Console, Anthropic's developer console.